**Q: I saw that the Server Cards proposal went Final. We run a few remote MCP servers with no card. Are clients going to stop connecting to us?**

No. SEP-2127, created 2026-01-21 and now Final, defines MCP Server Cards as an extension to the Model Context Protocol, and that extension is optional and additive. A Server Card is a static metadata document that helps clients discover a remote server before connecting. A server that does not publish one continues to work normally through standard MCP connections and runtime discovery.

The SEP requires no changes to core MCP protocol messages or connection flows. The same holds on the other side: clients that don't support Server Cards can ignore them and connect using configured endpoints.